For an agent to read `docs.example.com` or see it among search results while its Claude Managed Agents environment uses `limited` networking, that host has to be matched by the environment's host list. Without a match, `web_fetch` answers with an error result and `web_search` drops the site's results. When nothing is listed, both tools come back empty-handed: no page from one, no search result from the other. The list that decides this is `allowed_hosts`, and a host added there is opened to the sandbox too.